Three things stand between you and plain message text when listing a Claude Managed Agents session with the `ant` CLI: the surrounding event structure, the quotes around strings, and the interactive explorer that list commands launch by default in a terminal. `--transform 'content.0.text'` handles the first, `--raw-output` the second and `--format auto` the third. Note that the transform shows just the first block of each message.

```bash
ant beta:sessions:events list \
  --session-id session_01JZCh78XvmxJjiXVy3oSi7K \
  --type user.message --type agent.message \
  --transform 'content.0.text' --raw-output --format auto
```